A medical writer at a small biotech is reading through a trial-forecasting tool and wants to know which instruction trims an overlong chapter, and whether tables count toward the length limit.

The instruction is `clinical-trial-forecast/prompts/condense_part.md`, a prompt template of the Clinical Trial Forecast skill in Anthropic's GitHub repository anthropics/life-sciences. It has Claude condense one part of a report on a given indication and asset to a hard word ceiling, and the ceiling includes tables. The template opens like this:

```
READ FIRST — the style guide below overrides any conflicting instruction in this prompt.
{{style_guide}}
```

The names in double braces are placeholders. The task sentence further down uses `{{report_kind}}`, `{{indication}}`, `{{asset}}` and `{{max_words}}`. The style guide inserted at the top has the last word: where it conflicts with any other instruction in the prompt, the style guide applies.